A crossword-puzzle studio has an assistant that drafts clues. Its developer created it in Python with `model="claude-opus-5-6"` and now has three wishes on a sticky note: a different effort level, quicker replies, and a fixed place for processing. She can't see where any of them would go in the create call.

In Claude Managed Agents (beta), all three settings belong to the agent's `model` field. That field takes either a plain model ID string or an object. The string only names the model. The object holds the `id`, with `effort`, `speed` and `inference_geo` placed beside it:

```python
agent = client.beta.agents.create(
    name="Clue Writer",
    model={
        "id": "claude-opus-5-6",
        "speed": "standard",
        "effort": "high",
        "inference_geo": "global",
    },
    system="You write crossword clues.",
)
```

She should check model support first. Fast mode needs a model that supports it, and `inference_geo` on a model without support returns a 400 error.